If you'd like Claude Code to keep moving through routine decisions instead of pausing with questions, and you're willing to correct course when an assumption turns out wrong, choose the Proactive output style. Implementation begins the moment a task arrives, and Claude fills routine gaps with reasonable assumptions. Plan mode is entered only when you request a plan, and redirecting Claude remains possible at any time.